An operations manager at a medical billing company has been told that her firm needs a signed agreement with Anthropic covering its HIPAA obligations before building on Claude. She wondered whether any Anthropic customer, on any product, could request one.

The document she needs is Anthropic's Business Associate Agreement, or BAA, and its availability is restricted. Anthropic offers the BAA only to customers who use its HIPAA-eligible services, a group that includes services qualifying for zero data retention (ZDR), the arrangement under which Anthropic does not store inputs or outputs apart from stated exceptions. Her first task is therefore to establish that the service her firm plans to use is HIPAA-eligible. She should also expect that the BAA brings configuration requirements and limits on available features, and Anthropic has a dedicated article on the BAA with further detail.